**What `validate_document` catches**

`validate_document` is the static checker in the Python code of the Claude Cookbook guide "Content policy enforcement with Claude". It inspects a compiled ruleset and reports problems such as an invented field, an enum value outside its allowed set, and a context key leaking into a rule's `when` (violation) condition, which may use extracted fields only. In a live compile, the exact messages it produces are sent back to Claude to fix.

```python
problems = validate_document(doc, schema, context_schema)
```